**How to build a first voice profile in Claude Cowork**

"Write in my voice" is a Claude Academy use case for Claude Cowork, listed at about 10 minutes. The result is a profile of how you write, saved as your own custom skill named /my-voice.

1. **Consider the Productivity plugin.** This step is optional. If an admin manages plugins for you and Productivity is not available yet, move on, because the starting prompt in step 4 works without it.

2. **Connect your tools.** Claude works directly with your systems through connectors, and you add one connector for each tool you want it to use. To have Claude read your sent mail, for example, connect your mail. Permissions and access remain under your control.

3. **Create a project.** The project keeps the voice profile attached, along with the corrections you make later. Create one whichever way your writing reaches Claude, whether through connectors or from a folder of samples.

4. **Send the starting prompt.**

```
Read my sent messages and tell me about my tone and writing style.
```

Two choices in this prompt are deliberate. It is short and open, which gets a first read on your voice quickly and leaves room to sharpen the result afterward. It also points Claude at messages you really sent. A curated best-of collection shows your writing at its most polished, while the sent messages let the profile catch your real habits.

The description of tone and style that comes back is the starting material for the profile you save as /my-voice.